**Q: I've built plenty of servers and just want a quick local prototype. Do the `mcp-server-dev` skills still allow plain stdio, and what happens when I want to hand it to other people?**

Local stdio remains one of the deployment paths in the `mcp-server-dev` skills, and prototyping a Model Context Protocol (MCP) server is what it is there for. The skill notes an upgrade path for when you are ready to distribute: MCP Bundles (MCPB). An MCPB packages the local server with its runtime as a single `.mcpb` archive, which users can install without setting up Node or Python.